**Managing servers in the `/mcp` dialog**

The `/mcp` dialog in the Claude Code VS Code extension does more than add Model Context Protocol (MCP) servers, which connect Claude to external tools, databases, and APIs. From it you can sign in to a server, reconnect it, or turn it off. Removing a server is also possible when the server is saved at local, user, or project scope. Open the dialog by typing `/mcp` in the prompt box.